While building an internal dashboard for a school district's tutoring agent, Devon wrote a loop that asks for page 1, page 2, page 3 of the agent's history and guesses when to stop.

Page numbers are the wrong model here. The Claude API's List Agent Versions endpoint (beta, Managed Agents), `GET /v1/agents/{agent_id}/versions`, paginates with opaque cursors, which are strings to be passed back as received and not built or interpreted. Devon's first request omits the optional `page` query parameter. The response's `next_page` field holds the cursor for the following page, and he sends that string as `page`:

```bash
curl "https://api.anthropic.com/v1/agents/$AGENT_ID/versions?page=$NEXT_PAGE" \
    -H 'anthropic-version: 2026-10-21' \
    -H 'anthropic-beta: managed-agents-2026-04-01' \
    -H "Authorization: Bearer $ANTHROPIC_API_KEY"
```

The stopping rule needs no guessing: `next_page` is null when there are no more results, so the loop ends there.